`builtinBrowserDefaultDomainPolicy` is a managed-configuration key for Claude Desktop on 3P (third-party deployments), available since version 2.2553.0. It decides whether Claude may, by default, open sites in the built-in browser, the in-app browser where users and Claude work with web pages. The key is an enum with two values: `allow`, which is the default and also applies when the key is unset, and `block`. The policy limits Claude alone, so users can still view any site. When it is `block`, sites on the allowed list open even if `allowedEgressHosts` omits them.

```json
{ "builtinBrowserDefaultDomainPolicy": "block" }
```